Rashida runs internal tools for a regional plumbing supplier. She built a small bot for Zoom Team Chat so warehouse staff could ask about stock, but her server log stays empty no matter what anyone types to it.

The Team Chat troubleshooting guide in the partner-built Zoom plugin for Claude, kept in Anthropic's knowledge-work-plugins repository, covers this case under "No Events Arriving" for the Zoom Chatbot API. It lists three checks. First, her endpoint, the address that receives Zoom's webhook deliveries, must be publicly reachable over HTTPS. Second, she should confirm that the correct app and account are installed and subscribed. Third, she should review the verification settings, meaning the secret token and the validation flow. Rashida starts with the first check and finds that her endpoint answers only on the office network.